The content-strategy skill in Anthropic's Small Business plugin has a fallback for missing output connectors. Its 30-day content brief can be delivered as a Notion page or a Canva Doc when the owner's stored preference asks for one. If Notion or Canva is not connected, the skill tells Claude to deliver the visual artifact instead, meaning the house-style HTML page, and to say that the missing connection is the reason.